**I created an MCP tunnel in the Claude Console, but when I build an agent and click + MCP Server, it isn't listed. Why not?**

There are two causes, as listed by the `/create-docker-mcp-tunnel` command in the mcp-tunnels plugin. Either the tunnel has no active certificate, or you are looking for it in the wrong workspace.

For the first, register a certificate authority (CA) certificate: open the tunnel detail page, go to **Certificates** → **Add certificate**, and upload `data/ca.crt` from your deployment directory. The tunnel status changes to **Active** once a certificate is registered, and it won't appear in the picker before then. For the second, open the session in the workspace the tunnel belongs to.